The relay's wait time was raised last week, so the developer at a construction-estimating firm is surprised that long bid summaries still fail. Her agent receives each model reply in one piece, and a reverse proxy that the network team manages sits in the same path with its original settings.

When self-hosted Claude Managed Agents runs without streaming, which happens only with the `gateway` provider and its `streaming` setting off, the read-timeout fix covers more than the model gateway. The gateway's proxies need raised read timeouts too.

The target is the same everywhere: match `limits.model_call_timeout`, which is 20 minutes unless the server's configuration changes it. She lists each proxy associated with the gateway and asks the network team to set its read timeout to that value. The same step comes first when turning streaming off on a server that currently streams.